**Q: `url_sources` on web fetch: which Anthropic Python SDK version? I see conflicting numbers, 1.6.0 and 1.12.0.**

Both numbers are correct, because they refer to different places. Version 1.6.0 (2026-09-15) added `url_sources` to the web fetch tool. Version 1.12.0 (2026-10-07) added `url_sources` to the `web_fetch` tool config in Managed Agents. If you configure the tool for a Managed Agents agent, 1.12.0 is the version that applies to you.

An earlier web fetch change is worth knowing for error handling: version 1.5.0 (2026-09-10) added `content_too_large` as a `web_fetch` tool error code.